When a team wants an agent built on Claude to follow its own procedures, it can collect the relevant instructions, scripts, and templates in a single folder. Claude does not load that folder for every job; it brings the contents in only when the task at hand requires them. Anthropic's name for such a folder on the Claude Platform is a skill, and the Skills API is how developers upload their own.